A Claude Code mod test can play the user who picks "Run it" when the mod asks a question. The question reaches the test as an `AskUserQuestion` tool call, so the stand-in answer belongs in the `tool.call` stub, and it resolves the mod's `$.ui.ask`. Other tool calls the mod passes on arrive at that same stub, which is why `e.tool` should be checked before building the answer:

```typescript
on('tool.call', ($, e) =>
  e.tool === 'AskUserQuestion'
    ? { result: { answers: { [e.questions[0].question]: 'Run it' } } }
    : { result: 'ok' })
```